**From alert to review with the Rootly plugin for Claude**

The Claude marketplace on claude.com lists a Rootly plugin whose scope spans incident response, alert triage, deploy checks, service health, on-call, communications, and retrospectives. Four of its skills can be laid out along the life of an incident.

**An alert fires.** The `alert-triage` skill is meant for pages and alerts. After assessing a Rootly alert or a group of alerts, it advises the responder to open an incident, add the alert to an incident that already exists, hold off until a clearly stated recheck condition, or dismiss what has been verified as noise.

**The incident is active.** Investigation belongs to `incident-response`, which works on outages and live incidents using Rootly context. A team can ask it to look into a failure, gauge the impact, or pick mitigation or responders. When several incidents are open simultaneously, it can be asked to compare them.

**People need updates.** The `incident-communications` skill drafts updates from Rootly incident evidence for responders, executives, or customers, and it also drafts incident commander handoff updates. Stakeholder briefs and status-update drafts are its intended uses.

**The team looks back.** For the post-incident review, `retrospective` prepares sourced metadata, a timeline, impact evidence, facilitation questions, and action proposals. Besides retrospectives themselves, it is meant for reviews of incident action items.